The Data retention page in the Claude Console is where Claude Platform users find **Connect storage**, provided **Organization** is selected at the top. It's the entry point for connecting a bucket of your own for Enterprise Frontier Safeguards (EFS), a beta feature. Check that **Google Cloud Storage** is selectable under it. If it isn't, contact your Anthropic account team before you start part 1 of the setup, which is checking your Google Cloud organization policies.